A `cache_control` breakpoint at the end of the system prompt caches that prompt apart from the conversation. This placement maximizes prompt cache hits when a Claude Messages API request uses threshold compaction, the beta (`compact-2026-01-12`) that summarizes older context at a token trigger. When a compaction happens, the system prompt stays valid and is read from cache, while the summary alone is written as a new entry. Long system prompts therefore remain cached across multiple compaction events.